`claudeCodeProcessWrapperEnabled` is a Claude Desktop key that, when turned on, has the launcher named by an SSH host start Claude Code. On Amazon Bedrock with a named AWS profile, this keeps new SSH sessions on that host from using the host's profile. The effect depends on both sides. With the key off or unset, or with no launcher found on the host, a new session signs in with the host's profile, which Claude Desktop 7.37095.0 or later supports on Linux and macOS hosts.